A public library's catalog backend is written in Java, and its maintainer wants Claude Opus 4.6 to suggest similar titles, using the AWS credentials already configured on the server.

With Anthropic's Java SDK, `BedrockBackend.fromEnv()` becomes the client's backend for Amazon Bedrock's `bedrock-runtime` endpoint and relies on the default AWS credential provider chain:

```java
import com.anthropic.bedrock.backends.BedrockBackend;
import com.anthropic.client.AnthropicClient;
import com.anthropic.client.okhttp.AnthropicOkHttpClient;
import com.anthropic.models.messages.MessageCreateParams;

void main() {
    AnthropicClient client = AnthropicOkHttpClient.builder()
        .backend(BedrockBackend.fromEnv())
        .build();

    var message = client.messages().create(
        MessageCreateParams.builder()
            .model("global.anthropic.claude-opus-4-6-v1")
            .maxTokens(256)
            .addUserMessage("Hello, world")
            .build()
    );
}
```

Starting the model ID with `global.` sends the call to the global endpoint, which routes requests dynamically for maximum availability.

One upgrade risk applies. The latest SDK defaults to API version `2026-10-21`, which models numbered 4.6 or lower don't support on Bedrock, and such requests can fail with a 400 error. The build should pin the last major SDK version before that API version.